# Design note: what a plugin eval case controls in the child session

`claude plugin eval` (Claude Code v2.1.269 or later) runs the agent under test as a `claude -p` child process with the plugin loaded. A case's fields shape that child session, but the person launching the command keeps several controls.

**Flags beat fields.** `model` selects the model for the agent under test, with the child session's default as the fallback, and `--model` replaces it. `runs` (default `3`, allowed range 1 to 50) counts runs per arm, an arm being one side of the plugin versus no-plugin comparison, and `--runs` replaces that. Every run is a real model call billed to your plan usage or API account.

**A case requests tools but doesn't grant them.** `allowed_tools` defaults to `[]` and lists what the case wants. Anything beyond the read-only set still requires `--allow-tools`, although a mod in the plugin can allow a call beyond a grant unless Claude Code's built-in guard blocks it. Removal needs no flag: `disallowed_tools` takes exact built-in tool names. `append_system_prompt` adds text after the child session's system prompt.

```markdown
---
allowed_tools: [Read, Glob, Grep, Skill]
disallowed_tools: [Agent, TaskStop]
append_system_prompt: Answer in English.
env:
  EVAL_BUILD_TARGET: release
---
```

**The environment is narrow.** `env` defaults to `{}` and adds variables for the child session. Its keys have to match `EVAL_[A-Z0-9_]*`, and one nonconforming key fails the run.

Inheritance from your shell is restricted to an allowlist. It covers basics such as `PATH` and locale, proxy and certificate settings, model provider selection and authentication variables, `EVAL_*`, and most (not all) `ANTHROPIC_*` and `CLAUDE_CODE_*` configuration. A plugin that depends on some other value, such as a toolchain setting, receives it only if you export it with an `EVAL_*` name.